**Watching a LlamaIndex agent's steps as it works**

Which tool did the agent choose, what did it send, and what came back? In the Claude Cookbook's Python ReAct notebook (March 2, 2024, configured with Claude Opus 5.5), each query over the QueryEngine retrieval tools prints the answers as labeled lines. Thought gives the reasoning, Action gives the tool name such as `lyft_10k`, Action Input shows the arguments, and Observation shows the result. One last Thought and an Answer end the output. The agent producing this trace is a LlamaIndex `ReActAgent` created with `verbose=True`:

```python
agent = ReActAgent.from_tools(query_engine_tools, llm=llm, verbose=True)
```